For a pipeline review run with Claude, query syntax and API formats might be specified by a Salesforce server using the Model Context Protocol (MCP). Which records come first, how they are cross-referenced against Slack conversations for recent context, and how the output is structured would be specified by a skill. Anthropic uses this case in "Extending Claude's capabilities with skills and MCP servers" (December 2025) to illustrate its rule of thumb: correct use of a server and its tools belongs in MCP instructions, and use for a given process or multiserver workflow belongs in skill instructions.